A text or photo post for a Facebook Page or a LinkedIn company page, a text or image post for Threads, and a local post for Google Business Profile can all be published from Claude through Windsor.ai. The Claude marketplace listing that claims these formats belongs to the plugin named Windsor.ai for Social Media.